**Q: Keys and buckets for Claude on Google Cloud's Agent Platform are set by region code. How do I tell which code applies to my requests? Some go through the global endpoint.**

For Google-managed project data controls, a beta feature of the Claude API, a request's region depends on the Google endpoint it is sent to:

- `us` is the US multi-region endpoint and the regional endpoint of every location whose name starts with `us-`.
- `eu` is the EU multi-region endpoint and the regional endpoint of every location whose name starts with `europe-`.
- `sg` is the `asia-southeast1` regional endpoint.
- `global` is the global endpoint, wherever Google serves the request.

Your global-endpoint traffic therefore counts as `global`, even when Google serves it from a US or EU location. Anthropic may add regions.